The routing table in Step 2 of the Claude for Manufacturing `onboarding` skill sends each uploaded file to the later setup step that needs it. A tabular export goes to Step 3 and is mined for source identity, cadence, timezone hints and shift times. An asset or equipment register goes to Steps 3 and 7 for vocabulary and machine classes. A routing or cycle-time export goes to Step 7, giving setup hours and cycle times by work center as candidate machining data. A shift calendar or HR document goes to Step 4 for the shift pattern and a day-boundary hint only.